"If your best people are paying out of pocket to get around your limits, you've already lost more than the license would've cost." The remark comes from Kris Efland, VP of Engineering at Deepgram, and describes the period before the speech-AI company gave engineers formal access to Claude. During that time usage outran any official plan, as engineers who had started on personal API keys moved to self-funded Claude Max subscriptions.